**Q: Our network team wants the exact identities to permit through the VPC Service Controls perimeter for Claude's Enterprise Frontier Safeguards. Where do I look them up?**

The perimeter must allow the EFS service accounts, and they appear in three places for Enterprise Frontier Safeguards (EFS, in beta) on Claude Models on Google Cloud (Google managed):

* `cms-setup/accounts.tf` in the Terraform module
* the commands that link a Google Cloud project
* the commands that give access to your encryption key

VPC Service Controls can block EFS setup, so speak with your Anthropic account team first, before working through the steps. Your Google Cloud account team can help too.